**Q: Subagents are one-shot, so my lead has to re-send all the background for a second question, correct? (Claude Managed Agents)**

That isn't how Claude Managed Agents (beta) treats them. A subagent's session thread, the isolated event stream holding its conversation history, is persistent. The lead can message a subagent it called earlier, and that subagent still has everything from its previous turns. If a reviewer subagent flagged three problems, the lead can return after fixing them and ask the same reviewer to look again without restating the findings. The thread stays available until you archive it. Workflow runs behave differently: the agent can't send follow-ups to a run's threads, and the server archives each by the end of the run. Idle subagent threads count toward the session's limit of 25 child threads.